The funding-digest skill, from the partner-built S&P Global plugin in anthropics/financial-services, handles thin data openly on its slide. A sector with zero funding rounds gets an explicit line, "No transactions recorded in [Sector] during the period", because the skill regards absence of activity as informative. If most transactions have undisclosed pre-money and post-money valuations, the skill calls for a footer annotation noting the limitation, "—" in the table, and a different stat card metric, such as Median Round Size, in place of Avg Pre-Money.